# Design Note: Ad-Hoc Middleware and Planned MCP Interceptors

**Context.** A platform team maintains a sidecar for one agent, a proxy for another, and a gateway for a third. None of these pieces can be reused elsewhere. The Interceptors Working Group of the Model Context Protocol (MCP) exists because of this pattern: sidecars, proxies, and gateways built for cross-cutting concerns mostly cannot be reused and do not interoperate, which produces an M × N integration problem.

**What the planned design offers.** An interceptor is a component that validates or transforms a context operation. Under the group's charter of 2026-04-21, interceptors are to be found and called with MCP's existing JSON-RPC patterns. That approach is intended to hold whether an interceptor runs in-process, as a sidecar, or as a remote service. All of this was planned work on that date, not an accepted part of MCP.

**The gateway.** The team's gateway remains relevant, because the working group treats gateways as a key way to deploy interceptors. Gateway-based patterns and the shared concerns of routing, policy, and observability are subjects of coordination with the Gateways IG. Interception points at the transport level are coordinated with a different body, the Transports WG.

**Guidance to watch for.** The working group's documentation scope has four parts:

- authoring interceptors
- deployment models (in-process, sidecar, remote service)
- chain configuration
- migration guidance from ad-hoc middleware approaches

The fourth item addresses this team's situation most directly, and the second bears on where each existing component's logic could run.